**Ando: Team Messaging for People and AI Agents**

Ando is a plugin on the Claude marketplace. Its listing describes it as team messaging for people and AI agents, and names three things a user can do with it: read shared conversations, find decisions with source links, and send team updates with context.

The plugin has two kinds of parts. One is the Ando connector, which connects to mcp.ando.so. The other is a set of six skills, each a named capability with a description of when to use it: ando-alert-channel, ando-build-mini-app, ando-catch-up, ando-connect-apps, ando-connect-first-agent and ando-coordinate-work.

Two of those skills show the range of the set, because one reports on existing activity and the other makes something new.

The reporting skill is ando-catch-up. It produces a summary of activity in one of three scopes: an Ando channel, a project, or a bounded time window. Decisions, blockers, and requests are included in the summary. The listing recommends it for catch-ups, for project updates, and for learning what changed since a specified time.

The building skill is ando-build-mini-app. A miniapp in Ando serves a team workflow, and the listing's examples are triage, structured input, and a shared interactive view. The skill can build a new miniapp or refine one that exists, and its stated use is to design, validate, and publish a miniapp to the intended audience.